**My Google Calendar tools in Claude are all on Needs approval, so I assumed I'd always get a prompt. Why did Claude add an event without asking?**

The likely cause is the **Auto** permission mode. In **Auto**, Claude can use a tool marked **Needs approval** without asking you, unless an automated check flags the action as risky. New conversations can start in **Auto**, so you may have been in it without choosing it.

That automated check is not a guarantee, since it can miss risky actions. Selecting **Skip all approvals** in Cowork removes even that check. To approve each Google Calendar change yourself, set **Permission mode** in the message box to **Manual**, which may read **Manually approve**, before you ask for the change.